Some Python MCP servers hold persistent connections, expose data endpoints, or log, report progress or use elicitation. For those cases Anthropic's mcp-builder skill points to lifespan management, registered resources and context injection respectively. It also asks about structured output through TypedDict or Pydantic models, and whether a suitable transport, either stdio or streamable HTTP, has been chosen. The Python MCP Server Implementation Guide gathers these five checks under Advanced Features, which apply only where relevant.

```python
mcp = FastMCP("example_mcp", lifespan=app_lifespan)
```